**My Ruby MCP server broke after I added a debug `puts`**

*Q: I dropped a `puts "got here"` into my Ruby MCP server, which runs over stdio, and now it stops working. A debug line is harmless, surely?*

A: In a STDIO-based Model Context Protocol (MCP) server it isn't harmless. Ruby's `puts` and `print` write to standard output (stdout) by default, and anything extra written to stdout corrupts the JSON-RPC messages and breaks the server. Never use either method in a STDIO server. Remove the line and send your debug output to stderr:

```ruby
require "logger"
logger = Logger.new($stderr)
logger.info("got here")
```

The rule is specific to the STDIO transport. An HTTP-based MCP server can log to standard output without trouble.